Level 1 of the Zoom Video SDK for Windows singleton tree holds the helpers, the objects that control your own streams. The Zoom plugin's Windows guide lists four of them at this level, for video, audio, screen share and chat. Each is fetched from `sdk`, the root `IZoomVideoSDK` singleton:

```cpp
IZoomVideoSDKVideoHelper* videoHelper = sdk->getVideoHelper();
IZoomVideoSDKAudioHelper* audioHelper = sdk->getAudioHelper();
IZoomVideoSDKShareHelper* shareHelper = sdk->getShareHelper();
IZoomVideoSDKChatHelper* chatHelper = sdk->getChatHelper();
```